Dynamic filtering, in the Claude API's web search and web fetch tools, is the step where Claude trims results inside the code execution environment so that the filtering happens before anything reaches the context window. It relies on code execution, yet it needs no extra setup from the developer. Whenever dynamic filtering runs, the API automatically provisions the code execution required for that request, so the code execution tool does not have to be added to the request for this purpose.